**Q: Does Claude produce its whole reply in one pass when I call it on Google Cloud's Vertex AI?**

No, text generation is iterative. Claude's output layer produces probabilities for each possible next word, and Claude selects one using a mix of probability and randomness. It then adds that word to the sequence and repeats the entire process to get the word after it.

The loop continues until a stopping condition is met. After each generated token (a chunk of text such as a word or part of a word), Claude checks whether it has hit your max tokens limit, generated an end-of-sequence token, or encountered a predefined stop sequence. Once generation completes, Vertex AI sends the response to your server.